A brief recap at the end of each day, with the most important follow-ups already written in the user's own voice, is what one HubSpot product manager gets from six connected tools: Gmail, Calendar, Fellow, Slack, Google Docs and Linear. Sejal Parikh, Staff Product Manager, told Anthropic in a Q&A on Claude Cowork that the Claude skill producing it, a daily reflection, is the skill Parikh would never give up.